**`httpx2.AsyncClient(auth=provider)` with the MCP Python SDK**

`httpx2.AsyncClient(auth=provider)` attaches a client credentials provider to an HTTP client in the Model Context Protocol (MCP) Python SDK. That HTTP client is passed as `http_client` to `streamable_http_client`, imported from `mcp.client.streamable_http`, and the resulting transport is given to `Client` from `mcp`. In the code below, `provider` is an instance of `ClientCredentialsOAuthProvider` or `PrivateKeyJWTOAuthProvider`.

```python
import httpx2

from mcp import Client
from mcp.client.streamable_http import streamable_http_client


async def main(provider) -> None:
    async with httpx2.AsyncClient(auth=provider) as http_client:
        transport = streamable_http_client(
            "https://mcp.example.com/mcp",
            http_client=http_client,
        )
        async with Client(transport) as client:
            tools = await client.list_tools()
            print("Available tools:", [t.name for t in tools.tools])
```